# How to send Transcripts and Safety Cases to your bucket on Claude Platform

These steps apply to Enterprise Frontier Safeguards (EFS, in beta) on Claude Platform, for a workspace that keeps Sealed Safety Data in customer-owned storage, meaning a bucket in your own cloud account. Transcripts and Safety Cases share one destination, so this procedure covers both at once.

1. **Read the role names.** Look at the roles that give Anthropic access to the bucket. If the names begin with `anthropic-efs-<RoleDigest>-`, the bucket qualifies. If they are fixed names like `anthropic-efs-ingest`, it does not. In that case, change to a new bucket and select the new one under both storage settings named below.
2. **Open the workspace's Data retention page** in the Claude Console, with the **Enterprise Frontier Safeguards** card selected.
3. **Find Safety Case and Transcript storage.** When that setting is absent even though the card is selected, get in touch with your Anthropic account team.
4. **Pick one bucket twice.** Choose it under **Safety Case and Transcript storage** and under **Sealed Safety Data storage**.
5. **Save.** Anthropic then verifies that the bucket has been set up for Transcripts and Safety Cases. A refusal halts the entire save, not only the one setting.

Step 4 deserves care, because a successful save does not prove that a mismatched selection works. If the two settings name different buckets, the save can go through and the bucket might still not receive Transcripts and Safety Cases.

The procedure differs on other platforms. Claude Platform on AWS and Claude Models on Google Cloud (Anthropic managed) each have their own EFS setup guide with the steps for **Safety Case and Transcript storage**.